**Python: what's the call to upload a file I want a Claude Managed Agents session to use?**

Use the Files API upload method in the Python SDK and pass the file as a `Path`:

```python
file = client.files.upload(file=Path("data.csv"))
print(f"File ID: {file.id}")
```

The returned object carries an `id`. That value is what you supply as `file_id` when you mount the file, meaning when you add it to a session's `resources` so that it shows up in the agent's sandbox. Uploading comes first and mounting second, so hold on to `file.id`.

Claude Managed Agents is in beta. This upload step doesn't apply on Amazon Bedrock, where sessions get files without the Files API.